**Q: The gateway is up and I've created credentials. How do I get its address onto everyone's machine so Claude Code uses it? And what if we have no way of pushing settings yet?**

Two things need to reach each developer: the LLM gateway's base URL and a credential. As the admin, distribute them through a Claude Code managed settings file and your secrets tooling. The base URL is the address that points Claude Code at the gateway, and the gateway credential is what the developer holds instead of your provider key.

If you don't have settings distribution in place, developers set the variables themselves by following the Claude Code instructions for connecting to a gateway. Either way, have each developer check for the configuration in Claude Code afterward, so distribution problems show up before they depend on the gateway.